Eligibility is the first check when a platform onboards an end customer to Enterprise Frontier Safeguards (EFS), which is in beta on Claude Models on Google Cloud (Google managed). The platform gets a download from Anthropic and looks for a match. No match means asking the Anthropic account team. A match lets onboarding continue, and the platform keeps the ID of what it downloaded for the profile creation step. That download is Anthropic's eligibility list, and its ID carries the prefix `elst_`.